A strict `switch` with a throwing default branch sits at the heart of a drone-photography firm's security summary. Its author wonders what happens on the day a value arrives that the code has never seen.

That day should be planned for, because the Compliance API's Security posture results can gain new `status` and `rating` values. Three fallbacks apply. A control with an unfamiliar `status` is counted by its `rating`. An unfamiliar `rating` is read as not Passed. An unfamiliar `state` on an attestation (a person's recorded verdict on a control) is read as not in effect. Allow-lists express this well in JavaScript:

```javascript
const passed = control.rating === "passed";
const a = control.attestation;
const inEffect = a !== null && (a.state === "in_force" || a.state === null);
```

Anything outside the listed values falls to `false` in both tests, and no exception is thrown.